**How wide is the package manager switch? Our stack is Java today, but PHP and Docker images are coming.**

All three are covered. Setting `allow_package_managers` to `true` on a `limited` Claude Managed Agents (beta) environment lets the sandbox reach public hosts for ten ecosystems, in addition to whatever is in `allowed_hosts`: code hosting, Node.js, Python, Rust, Go, Java, Ruby, PHP, Ubuntu (apt) and containers.

Two cautions apply. Anthropic maintains the host list and can change it. Also, if your agent processes untrusted input, a successful prompt injection (instructions planted in content the agent reads) could use one of these hosts to copy files out of the sandbox, because access is granted by host and not by operation.